The BFF cost inconsistency is a known bug that the QuickDesign skill in anthropics/claude-plugins-community documents for Seedance 2.0 Reference-to-Video (R2V), placing it in the BFF runtime and not in the CLI. The registry computes cost as `per_second × duration`, for example 12s × 21cr/s = 252cr at 1080p. When the registry cache is cold, the BFF runtime occasionally falls back to the legacy `(duration/5) × 200`, giving 480cr for the same length. A job's actual `token_cost` can be compared with the registry figure using:

```bash
quickdesign video status seedance <reqId>
```